**How real GitHub credentials stay out of a Claude Code cloud session's VM**

Your actual GitHub credentials stay outside the virtual machine (VM) of a Claude Code cloud session in an Anthropic-hosted environment, whichever network access level the environment uses. Every GitHub operation is routed through a dedicated service for this purpose, the GitHub proxy. A session in a self-hosted environment relies on your deployment's credentials for git authentication instead, and the deployment can choose among options such as per-session minted credentials or opting in to that proxy.